Secrets should stay out of a sandbox's environment and out of its files, according to the README of the openshell-policy quickstart in Anthropic's claude-quickstarts repository. The instruction applies to the NVIDIA OpenShell sandboxes where Claude Managed Agents sessions run their tools. It follows from a gap in the reference: OpenShell's credential injection has not been wired up there.